Being approved for Enterprise Frontier Safeguards is separate from having a given feature approved, so a caller of the Claude platform's User Profiles API has to check the feature it needs in the `features` map. Program-level approval by Anthropic shows as `active`, an outstanding decision as `pending`, and either a refusal or a removal from the program as `rejected`. Those three values appear in `status`, the `UserProfileProgramStatus` field of `UserProfileEfsProgram`.